The subagent propagation check applies when hill-climbing an eval on a Claude-powered flow that spawns subagents. It confirms two things: that the parameters being iterated on (model, effort, prompt) actually reach every subagent, and that traces capture the subagents' turns. The check matters because a knob can fail to propagate without any visible sign, and each round spent adjusting that knob is then a no-op.